An architecture firm's review tool carries just over 100,000 tokens of building specifications per chat. The developer plans to lengthen storage whenever an architect leaves for a site call and needs a price for that move. Switching the prompt cache from 5 minutes to 1 hour makes the first request that adds a turn rewrite the whole prompt. Anthropic measured this on October 21, 2026, with `max_tokens` at 16, priced from the `usage` fields at list prices. That request cost $2.01 USD on Claude Fable 5.1, against $0.026 USD for a turn that read the cache. Claude Opus 5.5 cost $0.80 versus $0.020, Claude Sonnet 5.5 $0.40 versus $0.010, and Claude Haiku 5.5, at its long context prices, $0.10 versus $0.005. The developer should budget that one-time rewrite for every mid-conversation switch.